Backend knowledge-base CRUD (create, read, update, delete) or automation scripts for Zoom Virtual Agent call for two extra skills in the partner-built Zoom plugin for Claude: rest-api and oauth, used together. Implementing Contact Center app surfaces inside the Zoom client calls for a different companion, the contact-center skill. Both conditional instructions to Claude come from the routing guardrail of the plugin's `build-zoom-virtual-agent` skill, which is stored in Anthropic's GitHub repository anthropics/knowledge-work-plugins.